A camera, microphone or sharing feature that is unavailable in a macOS app using the Zoom Video SDK calls for two groups of checks. One group covers the privacy permission prompts shown by macOS and the app entitlements. The other covers which device is selected and the state of the active session. This advice is given under "Camera/mic/share unavailable" in the macOS troubleshooting guide of the Zoom plugin for Claude, in Anthropic's `knowledge-work-plugins` repository.